Wei, a data analyst, tried to show how long her Claude Code session had been running and got `754000` at the bottom of the screen. She expected something like twelve minutes.

Her script feeds the Claude Code status line, the bar that displays whatever a configured script prints after reading JSON session data on stdin. In that data, `cost.total_duration_ms` is the session's elapsed time in milliseconds, so it needs converting. Dividing by 1000 gives seconds. Dividing those seconds by 60 gives minutes, and taking them modulo 60 gives the seconds left over.

```python
import json, sys

data = json.load(sys.stdin)
duration_ms = data.get('cost', {}).get('total_duration_ms', 0) or 0
duration_sec = duration_ms // 1000
mins, secs = duration_sec // 60, duration_sec % 60
print(f"{mins}m {secs}s")
```

With this Python version, `754000` becomes 754 seconds and displays as `12m 34s`.